Single-pass self-filtering, in which Claude Opus 4.8 both finds code issues and decides which to report, calls for a threshold stated in concrete terms. A qualitative word such as "important" should be avoided. Name the consequences that make a bug reportable and the narrow class that may be skipped, as in this example:

```text
report any bugs that could cause incorrect behavior, a test failure, or a misleading result; only omit nits like pure style or naming preferences.
```